Who actually wrote that note on the shipping plan? Priya, who leads operations at a logistics startup, keeps running into this question when an AI helper acts under a human's login. She also dislikes exporting files for the helper, since it then works from a copy while everyone else edits the original.

Ambiguous, a workspace for human-AI collaboration available as a plugin in the Claude marketplace, takes a different approach according to its listing. Each AI coworker, meaning an AI agent that takes part in the team's work, has its own identity. It works in the same apps and on the same data as the rest of the team. For Priya, that means an agent in Ambiguous would appear as itself and would work on the shared shipping plan that her human colleagues use.